**Q: How can I tell whether a visitor's browser can handle video or screen sharing in an embedded Zoom meeting?**

Call `client.checkSystemRequirements()` on your Zoom Meeting SDK for Web client. The Meeting SDK web reference in the partner-built Zoom plugin for Claude uses this method to check browser compatibility. It returns an object with three properties to read: `video` shows whether video is supported, `audio` does the same for audio, and `screen` covers screen share.

```javascript
const client = ZoomMtgEmbedded.createClient();

const compatibility = client.checkSystemRequirements();
console.log('Video supported:', compatibility.video);
console.log('Audio supported:', compatibility.audio);
console.log('Screen share supported:', compatibility.screen);
```

The screen share result is under `compatibility.screen`.